**Where the MCP connector's beta name goes**

Opting in to the beta MCP connector, which lets Messages API requests use remote Model Context Protocol servers, means putting its version name in the right place. A hand-built HTTP request carries it in `anthropic-beta`. When another feature's beta is needed too, both names share that header with a comma between them:

```
anthropic-beta: mcp-client-2026-09-15,inline-tools-2026-09-15
```

Python SDK users don't write the header line themselves. They pass the name to `client.beta.messages.create` as `betas=["mcp-client-2026-09-15"]`.